**Uncaught exception in my Python MCP tool. Claude only saw "Error executing tool" and the tool's name. Where did the details go?**

Look in your MCP server's log. The MCP Python SDK (version 2) writes the exceptions that a tool doesn't catch to that log, so that you, the developer, can find the cause. Claude doesn't get the explanation: an ordinary exception such as `ValueError` marks the result as failed, but its message isn't sent.

If the log shows a failure you can expect again, such as a timeout or a lost connection, catch that exception in the tool and raise a `ToolError` instead. A `ToolError` passes your own message to Claude, saying what went wrong and what to do next.